Marcus leads a small mobile team. Last week he asked Claude Code to rework how the app handles sessions, and he got back edits across a dozen files, all built on a misreading of what he meant. Since then he has been chopping every request into tiny pieces out of caution.

A better safeguard is plan mode, the Claude Code mode for scoping work before editing begins. It is the recommended first step for anything touching more than a couple of files, because it catches misunderstandings before they turn into a twelve-file diff. Marcus enters it by pressing Shift+Tab twice (the first press enters acceptEdits mode) and asks Claude to plan the session rework without changing anything. A wrong assumption then shows up in the plan, where he can correct it in conversation before any code is written.